After submitting three storage hosts for his map-export connector, Oleg returns to claude.ai/directory/manage and finds a different label beside each. He also notices an old host that he no longer wants.

These labels track Anthropic's review of file hosts, which file transfers for Claude connectors require before Claude sends or fetches files. A host shows **In review** until a reviewer decides, and then **Approved** or **Not approved**. When a host shows **Needs your reply** or **Not approved**, Oleg clicks the status to answer the reviewer or see the reason.

Once a host is approved, he allows five minutes before using it, so an export test should wait that long. To drop the old host, he clicks the trash can button on its row. A reviewer approves removals too.